A genealogy site's assistant runs its census search on questions about living relatives and fills the year field with a birth year. The function is introduced to Claude as "Searches records." The team has limited time and wants to know what to fix first.

Start with the `description` in the Claude API tool definition. An extremely detailed description is the most important factor in tool performance. It should explain what the tool does, when it should and shouldn't be used, what each parameter means and how it changes the behavior, and any important caveats or limitations. A rewrite for the site's own function:

```json
{
  "description": "Searches scanned census records by surname and census year. Use it when the user is tracing an ancestor's household. Do not use it for living people. The year is the year of the census, not a birth year. Spellings may differ from modern ones."
}
```